Someone who wants context usage, costs or git status always in view in Claude Code may wonder whether that display spends API tokens. It spends none, because the shell script behind it is executed locally, however often Claude Code re-runs it. The feature is the status line, configured through the `statusLine` field in settings or generated with the `/statusline` command.